**Keeping GitLab credentials protected in Claude Code**

Nine GitLab token prefixes became subject to secret redaction in one Claude Code update: `glrt-`, `gloas-`, `glptt-`, `glagent-`, `glimt-`, `glsoat-`, `glcbt-`, `glft-` and `glffct-`. Two more kinds, routable `glpat-` and `gldt-` tokens, were fully redacted. Credentials stored on disk were covered as well, since the `glab` CLI config store was put under the same sandbox and credential-path protection as the `gh` CLI's. These changes shipped in Claude Code version 2.1.232.